**Q: I'm writing a parser for Claude API beta Messages responses. I assumed a `text_editor_code_execution_tool_result` block always holds the same kind of result object. Is that right?**

No, the block's `content` can be any of four things: an error object (`text_editor_code_execution_tool_result_error`), a view result, a create result or a str_replace result. Your parser needs a branch for each of the four. The block itself also carries a `tool_use_id` string.

The create result is small. Its `type` is `text_editor_code_execution_create_result`, and it has one boolean field named `is_file_update`:

```json
{
  "type": "text_editor_code_execution_tool_result",
  "tool_use_id": "<tool use id>",
  "content": {
    "type": "text_editor_code_execution_create_result",
    "is_file_update": false
  }
}
```

These shapes belong to the beta Create a Message endpoint, `POST /v1/messages`.